**Q: I've always paired `tool_use` with a `tool_result`. My paused response has a finished `tool_use` block and a resumption token. Should I attach the result when I resume?**

No. Resuming is a case where that habit doesn't apply. With Resumable Messages, the Claude API beta (header `resumption-2026-10-08`) that lets a paused turn continue in a later request, a complete `tool_use` block goes back without a `tool_result`. Treat it like the other complete blocks in `content`: add it to the turn's `assistant` message at the end of `messages`, set `resumption.token` to the paused response's token, and resend. This applies while `stop_details.resumption` has the type `available`. A response that stops with the `stop_reason` `tool_use` is a different case, because its `stop_details` has no `resumption` field at all.